**Q: Where do I look for `schema_enforcement_failed` in a Claude API response? I expected an error body, or an explanation in `stop_details`.**

Look at `stop_reason`. On models later than Claude 5.5, a structured outputs response that fails to match its schema normally isn't an error at all. It arrives with a 200 status code and `stop_reason: "schema_enforcement_failed"`. The `stop_details` field is `null`, which shows up as `None` in Python, `nil` in Ruby, and `Optional.empty()` in Java. When you stream, the stop reason comes in the `message_delta` event.

Some platforms and features behave differently. Amazon Bedrock returns a 400 error or ends the stream with an error, and message threads, batch results, and OpenAI SDK compatibility also change what you receive.